Quick questions in an esports match-analysis app go to `claude-haiku-5-5`, and deep replay reviews go to `claude-opus-4-8`. The developer plans to condense early talk while retaining the last exchanges verbatim, and needs to know if both tiers allow it.

Both do on the Claude API. Keep-tail compaction (beta, header `compact-2026-09-04`) supports these models in the Messages API:

- **Haiku:** `claude-haiku-5-5`
- **Sonnet:** `claude-sonnet-5-6`, `claude-sonnet-5-5`, `claude-sonnet-5`, `claude-sonnet-4-6`
- **Opus:** `claude-opus-5-6`, `claude-opus-5-5`, `claude-opus-5`, `claude-opus-4-8`, `claude-opus-4-7`, `claude-opus-4-6`
- **Fable:** `claude-fable-5-2`, `claude-fable-5-1`, `claude-fable-5`
- **Mythos:** `claude-mythos-5-2`, `claude-mythos-5-1`, `claude-mythos-5`, `claude-mythos-preview`

On either tier, the app sends the older turns with `"compaction": { "type": "summarize" }` and puts the returned block before the kept turns. Cloud platforms can offer a narrower set: Amazon Bedrock's Messages API omits Claude Opus 5.6 and Claude Sonnet 4.6, for example, while `bedrock-runtime` includes them.